**Q: Should I use `/review` or `/code-review` in Claude Code? I've always treated them as separate commands. And what effort level do I get if I don't type one?**

They are the same command now: Claude Code 2.1.223 (August 6, 2026) made `/review` an alias of `/code-review`. It reviews either the current diff or a pull request:

```
/code-review <level> <pr#>
/code-review high
/code-review ultra
```

The first form targets a PR by number at a chosen effort level, and `/code-review ultra` runs a deep cloud review. That release also changed what happens when you omit the level: `/code-review` alone reuses the level you typed last. To change it, type a level explicitly, as in `/code-review high`, and later runs without a level will reuse that one.